`openssl req -x509 -newkey ec` generates the certificate authority for the egress gateway (`cma-egress`) of self-hosted Claude Managed Agents on Kubernetes. It needs OpenSSL 3.0 or later:

```bash
(umask 077 && openssl req -x509 -newkey ec -pkeyopt ec_paramgen_curve:P-384 -pkeyopt ec_param_enc:named_curve -nodes -days 825 \
  -subj "/CN=cma-server egress gateway" \
  -addext "basicConstraints=critical,CA:TRUE,pathlen:0" \
  -addext "keyUsage=critical,keyCertSign,cRLSign" \
  -addext "subjectKeyIdentifier=hash" \
  -keyout egress-ca.key -out egress-ca.crt)
```

Load the result into the cluster, then delete `egress-ca.key`. Whoever has that private key can impersonate any website to your sandboxes.